**Our gateway rejects headers it doesn't recognize. If it turns away the tool search ones from Claude Desktop, we only lose MCP tool search, right?**

Only in some cases. An LLM gateway for Claude Desktop on 3P (third-party) is required to accept the tool search headers and fields, and the feature that depends on them is MCP tool search. How far a refusal spreads depends on the status code. If the gateway refuses those headers and fields with any status other than 400 or 422, every message is affected, not only tool search.

Configure the gateway to accept the tool search headers and fields before rollout, and find out which status code it returns when it refuses something it doesn't recognize.